The `modernize-preflight` command of the code-modernization plugin for Claude Code tells Claude to run every one of its checks even when an early check fails. The goal is one complete readiness report, not just the first error. The command gives its reason: modernization runs "fail late and confusingly" when this step is skipped. Metrics silently degrade without analysis tools, tests can't run without a build toolchain, and dependency maps come out wrong when half the source isn't in the tree.